**What retraining changes: the third step of fine-tuning Claude**

A prompt tells Claude what to do in a given request. Fine-tuning works on the model itself: Claude is trained on a custom dataset built around a particular legal summarization need, so that it adapts to the use case. It counts as an advanced technique, one to consider in complex scenarios that go beyond standard prompt engineering.

The process has four steps: identify errors, curate a dataset, perform fine-tuning, and improve iteratively. Training takes place in step three. There the model is retrained on the curated dataset, and its weights and parameters are adjusted. The purpose is a closer fit to the requirements of the developer's legal domain and a better ability to summarize documents to the developer's standards.

Because step three learns from whatever step two produced, the contents of the dataset deserve attention. It should include two things: the original legal documents and the developer's corrected summaries of them. Take an employment agreement whose summary overlooked a restrictive covenant. The useful training example consists of the agreement together with a rewritten summary that reports the covenant properly. Supplying the document alongside its correction is what lets Claude learn the behavior that the developer wants.

One practical limit comes before any of this work. Fine-tuning of Claude is currently available only through Amazon Bedrock, so a project plan has to include that platform. The AWS launch blog gives further details at https://aws.amazon.com/blogs/machine-learning/fine-tune-anthropics-claude-3-haiku-in-amazon-bedrock-to-boost-model-accuracy-and-quality/.